**What a legacy usage request can keep**

Code written for Claude's legacy `/v1/organizations/usage_report/messages` and `/v1/organizations/cost_report` endpoints keeps its credential and `anthropic-version` header when it moves to the Usage and Cost Analytics API. It can go on sending `starting_at`, `ending_at`, and array parameters ending in `[]`, and reading the same pagination, token, and cost field names. Usage buckets are still `1m`, `1h`, or `1d`. Because the newer API is in beta, each request gains one header, shown last here:

```bash
curl --globoff "https://api.anthropic.com/v1/organizations/analytics/usage?\
starting_at=2026-09-01T00:00:00Z&\
ending_at=2026-09-08T00:00:00Z&\
group_by[]=model" \
  -H "anthropic-version: 2026-10-21" \
  -H "x-api-key: $ANTHROPIC_API_KEY" \
  -H "anthropic-beta: analytics-usage-cost-2026-08-24"
```